**Configure** is a link in the footer of a Claude Tag reply in a Slack channel. Clicking it shows that channel's connections, meaning the external services an admin has connected for the channel. Using it requires being signed in to one's Claude organization. The link doesn't appear at all on replies in org-shared channels. Asking `@Claude what can you access from this channel?` is another way to learn what Claude can reach. Claude Tag runs on Team and Enterprise plans.